Injecting media with the Zoom Video SDK for Windows relies on a different class for each kind: shared content uses `IZoomVideoSDKShareSource`, video uses `IZoomVideoSDKVideoSource`, and microphone audio uses `IZoomVideoSDKVirtualAudioMic`. Share preprocessing is covered by `IZoomVideoSDKSharePreprocessor` and video preprocessing by `IZoomVideoSDKVideoSourcePreProcessor`. A virtual speaker exists as `IZoomVideoSDKVirtualAudioSpeaker`. The partner-built Zoom plugin in anthropics/knowledge-work-plugins files these six classes together as the SDK's virtual devices.